# Troubleshooting: brokered sign-in on macOS for the local Microsoft 365 connector

**Applies to:** the local Microsoft 365 connector in Claude Desktop on 3P, on managed Macs that should sign in through the OS identity broker. The broker shows a system account picker, and its tokens carry the device identity claim that device-based Conditional Access policies evaluate.

**Where to look first.** Sign-in and Microsoft Graph errors go to `mcp-server-office365-builtin.log` in `~/Library/Logs/Claude-3p/`. The `main.log` file beside it holds configuration parsing and connection lifecycle messages.

**Symptom: the browser opens instead of the account picker.** Three causes are possible on macOS:

* Company Portal isn't installed.
* The SSO configuration profile hasn't been deployed.
* The broker redirect URI isn't registered.

Check the device and the app registration against each brokered sign-in requirement.

**Symptom: `AADSTS900971`, no reply address provided.** The local-mode app (the Entra public client app registered for this connector) lacks the macOS broker redirect URI. Register this value:

```
msauth.com.anthropic.claudefordesktop://auth
```

Once saved, it is listed under the **iOS / macOS** section of the registration.

**Symptom: `AADSTS53003`, blocked by Conditional Access.** A device-compliance policy is judging a sign-in that has no device claim. This often follows the first symptom, because a browser sign-in lacks the claim unless the browser itself provides the device identity. Satisfy the macOS brokered sign-in requirements, then restart Claude Desktop. The restart matters: with `microsoftAuthBroker` at its default of `auto`, a connector that has fallen back to the browser stays on the browser flow until the app restarts.